Diego administers servers for a call-coaching startup. A colleague hands him a Node backend that listens on port 3000 for a Zoom Realtime Media Streams (RTMS) app and asks him to expose its live socket through nginx under a subfolder. He needs the config.

The Zoom plugin's RTMS quickstart, in Anthropic's knowledge-work-plugins repository, supplies this block for deployments with a path prefix:

```nginx
location /my-app/rtms-socket {
    proxy_pass http://YOUR_RTMS_BACKEND_HOST:3000/rtms-socket;
    proxy_http_version 1.1;
    proxy_set_header Upgrade $http_upgrade;
    proxy_set_header Connection "upgrade";
}
```

Requests arriving on the prefixed path `/my-app/rtms-socket` are forwarded to `/rtms-socket` on the backend's port 3000, so the prefix does not appear in the backend path. Two values are placeholders: Diego swaps `YOUR_RTMS_BACKEND_HOST` for his backend's host and `/my-app` for the real prefix. The browser's Socket.IO path must then match the location he chose.